Only a parent organization owner can create or delete a key that spans all of the parent's organizations when that key has Compliance API scopes; with group scopes alone, a parent organization admin is enough, and an owner works too. Such keys depend on the parent being enrolled in Centralized Management and including a Claude Enterprise organization. They are managed at https://admin.claude.com/api-keys, the API keys page found under **Identity and access** on admin.claude.com.